The `model` value in a Claude Platform on AWS request is the plain first-party string, such as `claude-sonnet-5-6` or `claude-opus-5-6`. Nothing is added in front of it. This service is Anthropic-operated access to Claude through AWS infrastructure, and the `anthropic.` prefix has no place in its IDs, since prefixed IDs belong to the partner-operated Amazon Bedrock. A Python example:

```python
from anthropic import AnthropicAWS

client = AnthropicAWS()
client.messages.create(
    model="claude-sonnet-5-6",
    max_tokens=1024,
    messages=[{"role": "user", "content": "Hello"}],
)
```